**Default reach of a new connector in Claude Tag**

The Claude's connectors tab in Claude Tag has a broad default. The first credential added there for a service, such as HubSpot, is on in every workspace and channel as soon as it is saved. An admin who wants the HubSpot connector available in fewer places should look into where a new connector applies before clicking **Connect**, because that click saves it.